The sole in-house lawyer at a software company decides that a former reseller's breach letter is serious enough to track as its own dispute. He would rather not retype details that were already pulled out of the letter.

He is using `demand-received`, the skill that triages inbound demand letters in the litigation-legal plugin of Anthropic's claude-for-legal repository. When the user chooses to create a matter, the skill tells Claude to hand off to `/matter-intake`, with these items pre-populated:

- the counterparty, here the reseller
- the type
- the source, marked as an inbound demand letter:

```
source: demand-letter
```

- an initial theory framed defensively

The hand-off follows the triage recommendation and the lawyer's confirmation. Once he confirms, intake for the new matter starts with those four items already filled in, and the theory is written from the side that received the demand.